Dmitri's team reaches the Anthropic-operated Claude API through its Google Cloud project by setting `CLAUDE_CODE_USE_ANTHROPIC_GOOGLE_CLOUD`. He wants quicker responses in Claude Code during long refactors and needs to know what his setup permits.

That variable places him on Google Cloud (Anthropic managed). Fast mode is supported there on Opus 5.5 and later and on Fable 5.2, so he should pick one of those models. He can also use the Advisor in Claude Code v2.1.300 or later, which Google Cloud (Google managed) doesn't offer, though it is deprecated and turns off starting in January 2027.

His plan to trigger Claude Code from GitHub Actions won't work, because that integration is unavailable on Google Cloud (Anthropic managed). So are Channels, the analytics dashboard, server-managed settings, the `/design-sync` and `/import` commands, and the features that require a Claude subscription, with Desktop partially supported through Claude Desktop on 3P.